"I fetched the setup, so where is the list of what it can reach?" asks an engineer at a wind farm operator. She is building a weekly report on Claude in Slack, and the record she got back says nothing about permissions.

She is looking at the Bundle object of the Claude Tag API, which is in beta and open only to Claude Enterprise organizations. Its type is `beta_claude_tag_bundle`, found on `beta/organization/claude_tag/bundles`. That object holds three descriptive things: the Bundle's name, its description, and its instructions. The access that the Bundle grants isn't part of it.

Her report can take its title, summary, and guidance columns from the Bundle object. It shouldn't treat the absence of access data as a sign that the Bundle grants nothing, because this object doesn't carry that information for any Bundle.